**I work in research, and most AI coding stories I read are about product engineers shipping features. Did anything change for the researchers at Deepgram, or did they just keep their old setup?**

They replaced most of it. According to Anthropic's case study on Deepgram, which builds real-time speech-to-text and text-to-speech models, the research team swapped roughly 80% of its legacy stack for a new agent-native environment. The study names one concrete change in the researchers' work: porting models to new hardware became routine. This was reported as an outcome of Deepgram's wider rebuild on Claude, an effort the company calls DG2, whose aim was to remake Deepgram as an agentic company. The 80% figure is approximate and applies specifically to the legacy research stack.